**What is the "Workflow improvement planner" on Claude Academy, and who is it for?**

It is a Claude Academy use case for Claude.ai, filed under Operations and listed at about 15 minutes. It is aimed at nonprofits that have a process causing pain and want a structured plan for fixing it. In the use case, Claude helps the organization define its workflow challenge and then design an AI-powered solution that saves time and increases capacity. The central tool is an artifact: a planning template that Claude builds, which asks questions about the process you want to improve. Example processes include a monthly donor report and volunteer intake.